**Q: How does the fraud scoring in the desk_agent eval's Acme manual count days and look-back periods?**

Step 9.9 of the fictional Acme Insurance manual, used by the desk_agent eval in anthropics/claude-cookbooks, scores each claim against the indicator table in section 5.1 and counts only the indicators that the claim file supports. Two date conventions apply. Day counts are calendar days between the two dates, so June 1 to July 1 is 30 days. A window of N months ending on the date of loss opens on the same calendar day N months earlier and closes on the day before the date of loss, which leaves the loss date itself outside the window.